**At what stage does a forward proxy come into an MCP tunnel install? I figured I'd bolt it on afterwards.**

It comes first. If your network has a forward proxy, set it up before you install the Claude Enterprise MCP tunnel stack. Two cases let you skip that work: you already did it for this install, or you are adding a host, a procedure that copies the first host's files.

Watch the release, too. Images that you built for a forward proxy belong to the release that they were built on. If that release differs from the one whose signatures you are now verifying, build the images again on the release being verified.